**Which boxes do I tick in the Visual Studio Installer before building against the Zoom Video SDK for Windows?**

Select the "Desktop development with C++" workload. The `video-sdk/windows` skill in the partner-built Zoom plugin, part of Anthropic's knowledge-work-plugins repository, lists its pieces as the MSVC v142 or v143 compiler and the Windows 10/11 SDK, with C++ CMake tools as optional.

For a C# application, add a second workload, ".NET desktop development". Under it the skill names the .NET Framework 4.8 targeting pack and C++/CLI support. The latter matches how the SDK reaches .NET, since its C# integration is a C++/CLI wrapper. The skill marks this second workload as being for C# applications.